A trainee in purchasing finds a file called `4471-B-RevC-final-v2.pdf` and assumes from its name that the drawing is at Rev C. She asks whether that is enough to go on when preparing a quote request.

The `supplier-quote-request` skill in the Claude for Manufacturing plugin says it is not, and uses that same filename as its example. It tells Claude to read a drawing's revision from the title block on the drawing and not from the filename. In the skill's words, the filename "tells you what somebody typed. The title block tells you what the drawing is." Its checklist puts it more briefly: "Filenames lie." The title block reading is one of four revision checks, alongside the document library record, the ERP item master, and the open purchase orders and sales orders.